**Wrike plugin for Claude**

Wrike is a plugin listed in the Claude marketplace at claude.com/marketplace/plugins/wrike. Its tagline reads "Manage, update and move work forward from Claude". The listing describes the plugin as giving access to a Wrike workspace directly from Claude, where a user can plan, prioritise, update and track work. An "Add to Claude" link appears on the listing page, above the description and the list of tools.